Configurations evaluated per program and design cycle time are the two measures that one skill in the Claude for Manufacturing plugin lists as its metric. That skill takes a CAD model an engineer already has open in Autodesk Fusion and produces parameter variants of it, leaving analysis to a separate tool or a person. Its name is `design-space-explore`.